# Questions and answers: tokens and CI with the Claude Code GitHub Action

These answers cover the Claude Code GitHub Action (`anthropics/claude-code-action`), which runs Claude Code in GitHub Actions workflows and can push commits.

**Claude pushed a commit. Why didn't my CI workflow start?**
There are two things to check: the token that made the commit, and the events that your CI workflow listens for.

**What is wrong with the token?**
Look for this line under `with:` in the action's step:

```yaml
github_token: ${{ secrets.GITHUB_TOKEN }}
```

Commits made with the default `GITHUB_TOKEN` don't trigger workflows. That is GitHub's behavior, and it applies to Claude's commits whenever the action is given this token.

**How do I fix it?**
You have two options. Remove the line, and the action authenticates as the Claude GitHub App. Or pass a custom app token in place of the default one.

**The line isn't there, and CI still doesn't run. What next?**
Open the CI workflow and read its triggers. They must include the events that Claude's pushes generate, for example `push` or `pull_request`.

**The action reports an authentication error instead. Where do I begin?**
Begin outside the workflow. Try the API key or OAuth token on your own machine with `claude` and confirm that it is valid. Debug the workflow only after the credential passes that test. If inference goes through Amazon Bedrock, Google Cloud's Agent Platform or Microsoft Foundry, use the troubleshooting guidance for cloud providers instead.